**Q: Our team likes the Swift package that plugs Claude into Apple's Foundation Models framework, and I've got a patch I'd love to send upstream. Do they take pull requests, and how actively is it maintained?**

External contributions are not accepted for Claude for Foundation Models (the anthropics/ClaudeForFoundationModels repository), so sending a patch upstream isn't an available route. Its maintenance status has two other parts: the package is maintained on a best-effort basis, and it is provided as is.

Factor that into your planning, together with its beta status. The package targets the Foundation Models server-side language model API introduced in the OS 27 betas, and APIs may change before general availability. If your patch fixes a bug, you can describe the problem in an issue on the repository, where bug reports and feedback are welcome.